Finding which agent and model a given thread used, or comparing threads by status, context size and cost, can be done in the Claude Console for any Claude Managed Agents (beta) session. Open the session viewer, look at the list of all threads, and select one to see details such as its context usage. The list is on the Threads tab of the Inspector side panel.